**Q: I've been an analyst for years, so I assume the Motley AI plugin just has Claude write fresh SQL for every question I ask. Is that how it works?**

No. According to the Motley AI listing in the Claude marketplace, Claude answers questions with Motley's shared definitions instead of writing one-off SQL. Those definitions live in a semantic layer, which holds shared metric definitions, dimensions and table relationships for the connected business database. The listing gives two results of this approach: numbers stay consistent, and users can see how each one was calculated. A question about revenue, for example, is meant to use the revenue metric defined in the semantic layer rather than a query written only for that question.